**How do I rank my org's usage by output tokens instead of the total?**

Set `order_by=output_tokens` on `GET /v1/organizations/analytics/usage`. That endpoint belongs to the Usage and Cost Analytics API (beta), which reports historical usage and cost for Claude Console and Claude Enterprise organizations, and it returns token counts by type.

The usage endpoint accepts five `order_by` values:

- `total_tokens`, the default
- `output_tokens`
- `uncached_input_tokens`
- `requests`
- `time`

If you omit `order_by`, rows rank by `total_tokens`, largest first, and `order=asc` reverses that. For a time series, combine `order_by=time` with `time_bucket_width`. Raw HTTP calls need the `anthropic-beta: analytics-usage-cost-2026-08-24` header and an `anthropic-version` header, while the SDK and the `ant` CLI send both for you.